**When Claude for M365 loads the bootstrap `skills` array**

The `skills` array, the admin-provisioned skill list from an organization's bootstrap endpoint, is loaded by Claude for M365 (the Claude Office add-ins on third-party platform deployments) when the pane loads and at each scheduled bootstrap call before the response expires. Three user actions trigger an extra call to the endpoint: selecting New chat; starting a chat's first message, whether typed or picked from a suggested prompt; and opening a list of skills, by typing `/` at the start of a word or by selecting + and then Skills.